A pause after Step 4 gives the user a chance to read the draft protocol before the final document is produced, and that document is generated only once the user is ready. The pause sits inside a sequential run through Steps 0-5 that covers all the research of Research Only mode and also writes every protocol section. This run is Full Protocol mode of the clinical-trial-protocol-skill, a skill for device and drug trials in Anthropic's anthropics/life-sciences repository.